After a teammate edits an agent on Amazon Bedrock, a release manager named Tomás wants to see the settings as they stood before the change, not the latest ones.

In the Anthropic Terraform provider, which is in public beta, the `anthropic_beta_bedrock_agent` data source reads a Managed Agents agent on Amazon Bedrock, and its optional `version` argument picks which agent version comes back. The argument is a Number. Leaving it out returns the most recent version, so Tomás has to set it to reach an earlier one. If specified, it must be at least 1, which rules out 0.

```hcl
data "anthropic_beta_bedrock_agent" "earlier" {
  agent_id = var.agent_id
  version  = 2
}

data "anthropic_beta_bedrock_agent" "latest" {
  agent_id = var.agent_id
}
```

With both blocks in place, he can compare version 2 with the newest version.